# How a second MCP server joins a Claude Enterprise tunnel

An MCP tunnel in Claude Enterprise can serve more than one MCP server. Bringing another server onto a running tunnel takes two changes in two places. The first is a route in the tunnel stack, the software that you run on your own clusters or hosts. The second is a custom connector in claude.ai, added by someone with the Owner or Primary Owner role. A server that already has a route but lacks a connector needs only the connector.

A route maps a name to an internal address, and every tunnel stack needs at least one. It is written as a single line:

```yaml
docs: http://docs-mcp.example.corp:8080
```

The name on the left may contain lowercase letters, digits, and hyphens. The internal URL on the right follows the form `scheme://host:port` and has no path.

The path appears in the connector instead. Each MCP server gets one custom connector, and its URL is built from three parts: the route name, the tunnel domain shown on the tunnel's page, and the server's path. For the route above, a server that answers at `/mcp` on a tunnel whose domain is `abc123.tunnel.anthropic.com` has this connector URL:

```
https://docs.abc123.tunnel.anthropic.com/mcp
```

The number of routes has a hard ceiling. Once the count goes past 100, the tunnel client can't connect, and every route on it stops working, including the ones that were there first.

Research preview tunnels have their own upgrade guidance, which should be read before adding a server. Such a tunnel is identified from its page in claude.ai: it displays a **Beta** badge or **Beta token**, or it has no **Connect tokens** section.